The difference-in-seconds rule of a measured latency search fixes, before comparisons start, the test that decides whether two configurations really differ in speed. Configurations are combinations of model, effort and thinking for a Claude API workload, compared on an eval. The rule has two further entries for the quick first pass: the subset of tasks it uses, and the margin under the quality bar at which a configuration is dropped. An example margin is the quality noise plus a few points.